A pub-quiz app writes fresh questions each week. Its code, written for Claude Haiku 4.5, turns up a randomness setting for variety, starts the model's reply with a few words of its own to force a format, and caps reasoning with a fixed token count. After the switch to Claude Haiku 5.5, every call fails with a 400.

All three habits are rejected by Claude Haiku 5.5, and each returns a 400:

- `budget_tokens`, the manual thinking cap. Claude Haiku 5.5 supports adaptive thinking only.
- Assistant prefill, where the request supplies the opening of the assistant's reply.
- Non-default sampling parameters.

The sampling rule is stricter on API version `2026-10-21` (sent as `anthropic-version: 2026-10-21`): there Claude Haiku 5.5 rejects any sampling parameter value, even the default. The developer deletes all three from the request instead of resetting the sampling values.